# How to start a market sizing task with your own files in Claude Cowork

These steps apply to Cowork, the workspace in Claude, when the task is started from the Claude Desktop app.

1. **Install and open.** Download Claude Desktop and start a Cowork session.
2. **Share your material.** Select **Work in a folder** in the chat bar so that Cowork can use your existing research, company data or templates. To add individual files, use the **+** button. The analysis becomes more targeted as you supply more context.
3. **Keep the app running.** Claude reaches your local files through the Claude Desktop app while it is open, and it saves deliverables to your computer by the same route. The files that Claude uses are processed on Anthropic's servers.
4. **Send the prompt and answer any questions.** Claude may ask about market focus, geographic scope, time horizon and the assumptions you already hold. Settling these points early leads to a more finished analysis and fewer rounds of back-and-forth.
5. **Read the plan.** Claude builds a research plan and shows it in the sidebar. Before it starts pulling data, confirm that the plan covers the segments, geographies and frameworks you need. If you asked about North America, for example, check that the plan is scoped to that region.
6. **Move on to other work.** Cowork handles the full research and formatting loop, so you can open a new session from the sidebar in the meantime. A grey dot in the sidebar tells you when the running task needs your attention.